The teaser skill is part of the Investment Banking plugin in Anthropic's GitHub repository anthropics/financial-services. It drafts anonymous one-page company teasers for sell-side M&A (mergers and acquisitions) processes. A teaser of this kind is a compelling summary of the business that does not reveal the company's identity. It is designed to gauge buyer interest at the stage before an NDA (non-disclosure agreement) has been executed.